**Which tool measures what in a growing Claude Enterprise deployment**

To learn how many hours Claude saves or how many tasks it augments, an administrator surveys users periodically. To learn how many users are active, how far Claude has reached into each department, and which features people use, the administrator turns to the Admin dashboards and API. Surveys supply the productivity figures and the admin tooling supplies the adoption figures. Anthropic places both under Measuring Impact, where a scaling Claude Enterprise deployment moves beyond counting activity and shows business value.